Reading through fifteen captions drafted for the coming weeks, a candle maker finds that the first few sound like her and the later ones sound like a department store catalog.

The social-content-engine skill in Anthropic's small-business plugin calls this caption voice drift. It warns that when 12–20 captions are drafted in one pass, the early ones follow the brief's voice markers (short descriptions of the desired tone) while later ones tend to slip into generic marketing copy. Owners notice immediately, the skill says.

Its example uses a brief asking for "warm, conversational." Post 1 matches: "Our handmade candles are the perfect summer gift 🌿". Post 10 has drifted: "Elevate your ambiance with our artisanal fragrance collection." One countermeasure the skill gives Claude is re-reading the first draft caption before writing each new one.